**Update Bundle Plugins applies from the next session start**

Update Bundle Plugins, in the Claude Tag API beta for Claude Enterprise organizations, determines the plugin list for sessions that begin after the request. Sessions already under way are treated differently in each direction. An added plugin doesn't reach them. A removed plugin might stay with them, so a successful removal is no guarantee that a running session has lost the plugin.